**Q: We've got a draft issues memo from the diligence-issue-extraction skill. My understanding is that it carries the same privilege status as the data room documents it came from. Correct?**

Yes, that is what the memo's own notice says. In the corporate-legal plugin of Anthropic's claude-for-legal repository, the memo template opens with a work-product header, which differs by the user's role. A notice then states that the output is derived from virtual data room (VDR) materials that are privileged, confidential, or both, and that it inherits their privilege and confidentiality status. The notice warns that distribution beyond the privilege circle can waive privilege. It says to store the memo with the matter's privileged files and to make distribution decisions deliberately.